While migrating a travel-booking bot, a developer sets a one-hour cache lifetime for the whole request but leaves old code that tags the final message block. The Claude API answers with a 400. The request contains both of these:

```json
"cache_control": {"type": "ephemeral", "ttl": "1h"}
```

```json
{"type": "text", "text": "Any later flights?", "cache_control": {"type": "ephemeral"}}
```

The first is the top-level field that enables automatic prompt caching. The second is an explicit marker on the last block, which defaults to a 5-minute TTL (cache lifetime). An explicit marker on the last block whose TTL differs from the top-level field's is an error.

Matching the two TTLs clears the 400, but automatic caching then becomes a no-op, since the explicit marker already covers that position. Deleting the old last-block marker also resolves the conflict and leaves placement to automatic caching.